**Including cache tokens in an eval's dollar figure**

A dollar figure for a Claude eval run is incomplete if it counts only base input and output tokens at the model's per-token rate. Tokens written to the cache cost 1.25× the input price. Tokens read from the cache have a separate rate, and no single number holds for all models. The rule that covers these cases is to price every field in the run's `usage` data.